Which session, agent, environment, and caller need a short-lived model gateway token is spelled out each time a self-hosted Claude Managed Agents server asks your HTTP callback for a signed assertion. The request is a `POST` with a JSON body. `session` holds `id`, `agent_id`, and `environment_id`, while `principal` holds `issuer` and `subject`. The body also carries `version` with the value `1`, `purpose` with the value `"inference"`, and a `request_id`. Unrecognized fields should be skipped by your handler. This request is the first step of the `oauth_exchange` credential supplier.